**`.Aggregate()` or `.CollectAsync(aggregator)`: how do I choose?**

*Both seem to end with a finished message from a Claude stream in C#. What's the deciding factor, and can I combine them?*

The deciding factor is whether your code has to handle the individual events. In the Claude API C# SDK:

- When only the finished `Message` matters, call `await client.Messages.CreateStreaming(parameters).Aggregate()`.
- When events must be handled too, create a `MessageContentAggregator` (a helper that collects events as you read them), iterate over `client.Messages.CreateStreaming(parameters).CollectAsync(aggregator)`, and call `aggregator.Message()` after the loop. For `client.Beta.Messages`, the class is `BetaMessageContentAggregator`.

Don't combine them on one stream. Each pass over a stream sends a new request, so using both approaches means sending the request twice.